# Field guide for Amazon Bedrock teams moving to Claude Sonnet 5.6

**Start with the platform.** Anyone who reaches Claude through a cloud platform should confirm that platform's model ID and setup before updating code for Claude Sonnet 5.6. A read-only survey of the project is also available. Give Claude this command to get a list of what would break:

```text
/claude-api list what breaks moving to claude-sonnet-5-6. Don’t edit code.
```

Among the breaking changes, two have a Bedrock-specific side.

**Computer use.** On Amazon Bedrock, Claude Sonnet 5.5 accepts the `computer_20251124` tool. Claude Sonnet 5.6 does not, and a request that includes it gets a 400 error. The replacement is the `computer_toolset_20260801` toolset. Budget time for two jobs: switching to the toolset and updating the agent loop around it.

**Schema mismatches.** Structured outputs and strict tool use hold a response or a tool call to a schema. In rare cases a Claude Sonnet 5.6 response still doesn't match, and the signal depends on where the request ran:

| Where | How a mismatch shows up |
|---|---|
| In general | The response can carry the stop reason `schema_enforcement_failed` |
| Amazon Bedrock | An error is returned instead |

Claude Sonnet 5.5 doesn't return that stop reason, so older code is unlikely to have a branch for it. The rule for Claude Sonnet 5.6 is to check the stop reason and deal with failures ahead of parsing JSON or running a strict tool call. A codebase that serves both Bedrock and another route needs both paths: one that inspects the stop reason and one that catches the Bedrock error.